**`promptSuggestion:accept` in `keybindings.json`**

`promptSuggestion:accept` is an entry that Claude Code 2.1.359 added to `keybindings.json` on January 5, 2027. It belongs to the `PromptSuggestion` context. Binding it let a user change which key accepts a suggested prompt in Claude Code.

```
file:     keybindings.json
context:  PromptSuggestion
binding:  promptSuggestion:accept
```